One entry per step is the rule when writing traces for the Claude API skill's built-in hillclimb adapter. An invocation of a tool is written as `{role: "tool_call", name, content}`, and what the tool returned follows separately as `{role: "tool_result", content}`. The reason is that the adapter takes the file as it stands as a list of `Turn` objects, the transcript entries of state schema v2. It finds that list at `traces/<id>.json`.